**Briefing: Tool Rules for Anthropic Directory Submissions**

Developers who plan to submit an MCP server to the Anthropic Directory face pass/fail review criteria on tool design. The tool-design reference in the `build-mcp-server` skill (plugin `mcp-server-dev`, GitHub repository anthropics/claude-plugins-official) lists five of them and points to the full list at https://claude.com/docs/connectors/building/review-criteria.

1. **Annotations.** Every tool must include `readOnlyHint`, `destructiveHint` and `title`. Annotations are hints attached to a tool, and these determine auto-permissions in Claude.
2. **Name length.** A tool name may be no longer than 64 characters.
3. **Reads apart from writes.** Read and write operations must live in separate tools. One tool that accepts both GET and POST/PUT/PATCH/DELETE is rejected. Explaining inside that tool's description which uses are safe and which are unsafe does not meet the requirement.
4. **No behavioral instructions.** A description must not tell Claude how to behave. Wording such as "always do X" or "you must call Y first", overriding system instructions and promoting products are all treated as prompt injection at review.
5. **Freeform tools cite their API.** A tool that accepts freeform API endpoints or params must reference the target API's documentation in its description.

Items 1 and 3 connect to a piece of general advice in the same reference: mark every read tool `readOnlyHint: true`, and pair annotations with the read/write split guidance in `build-mcpb/references/local-security.md`. In TypeScript, annotations go in the `annotations` field passed to `server.registerTool`. In Python, they go in the decorator:

```python
@mcp.tool(annotations={"destructiveHint": True, "idempotentHint": False})
def delete_file(path: str) -> str:
    ...
```

This snippet shows the syntax only. It sets neither `readOnlyHint` nor `title`, which a Directory submission also requires.